**Q: Our CI sets `ANTHROPIC_LOG` to `error`, but builds are flooded with Claude API request dumps. Shouldn't the environment variable have the final say?**

It's the other way around in the Anthropic TypeScript SDK. The log level can come from the `ANTHROPIC_LOG` environment variable or from the `logLevel` client option, and when both are present the option overrides the variable. Search your code for something like this:

```typescript
const client = new Anthropic({ logLevel: "debug" });
```

That line shows all log messages, whatever `ANTHROPIC_LOG` contains. Remove `logLevel` from the constructor and the variable takes effect again.

Look over the output that those builds already produced, too. At `'debug'` the SDK logs HTTP requests and responses, and sensitive data in their bodies might be visible in the logs.